Before writing any application code, Sam, a systems administrator at an architecture firm, wants to test one lookup from the terminal and see what is recorded for a particular Slack attachment.

Get Bundle Target, a beta Claude Tag endpoint of the Claude API, can be called with curl. It retrieves one Bundle Target, the attachment of a Bundle to one Slack channel or workspace. Sam sets `BUNDLE_ID` to the Bundle's `capp_` identifier, `TARGET_ID` to the Bundle Target's `btgt_` identifier and `ANTHROPIC_API_KEY` to the API key, then runs:

```bash
curl https://api.anthropic.com/v1/organizations/claude_tag/bundles/$BUNDLE_ID/targets/$TARGET_ID \
    -H 'anthropic-version: 2026-10-21' \
    -H 'anthropic-beta: experimental-claude-tag-2026-10-21' \
    -H "Authorization: Bearer $ANTHROPIC_API_KEY"
```

The key travels as a Bearer token in the `Authorization` header. Both identifiers go in the path.